**`output_config={"format": ...}` in the `anthropic` Python SDK 1.x**

`output_config={"format": ...}` is where a raw dict describing the output format goes on the `anthropic` Python SDK 1.x. It replaces `output_format={...}` at every call site, and helper methods are no exception. One similar-looking usage stays untouched: a helper called with `output_format=Model`, where the value is a model class instead of a dict.

```python
# 0.x
output_format={...}
# 1.x
output_config={"format": {...}}
```